**I left the Ubuntu mirrors out of `allowedEgressHosts` and everything goes through our proxy, so the task VM in Claude Desktop on 3P can't reach them, right?**

Neither setting governs that traffic. In Claude Desktop on third-party (3P), `allowedEgressHosts` is the agent egress allowlist, which controls what the agent's web-fetch and shell tools can reach. It doesn't limit the security update checks of the virtual machine that runs the shell commands of tasks. Those requests also skip your proxy and go out directly from the device.

Your firewall is where you allow or block `archive.ubuntu.com`, `security.ubuntu.com`, and `ports.ubuntu.com`. If it blocks them, tasks continue to work, and the virtual machine's operating system is updated only when a Claude Desktop update delivers a new virtual machine version.